**Q: DevRev plugin for Claude: which tools handle issues?**

Four of them. The DevRev plugin in the Claude marketplace, which connects Claude to a DevRev workspace, provides these issue tools:

- `create_issue`
- `update_issue`
- `get_issue`
- `list_issues`

As the names indicate, the set covers creating an issue, updating one, getting one and listing issues. Note the plural in `list_issues`; the other three names use the singular `issue`. Issues have the largest group of tools in the plugin. Tickets and enhancements get three tools each, so issues are the only one of those three record types with create, update, get and list tools all present. The four issue tools are part of the 14 that the plugin lists in total.